**From an unfiltered sales query to a stronger Skill rule**

A regional sales report arrives with test accounts included, although the Agent Skill covers filtering them. Perhaps the rule is not prominent enough. The developer describes the miss to the Claude instance that helps refine the Skill (Claude A) and attaches the current `SKILL.md`. Possible recommendations include a reorganization that highlights the rule, a reworked workflow section, or stronger language, swapping "always filter" for "MUST filter." After the update, similar requests go to the Skill-loaded agent, Claude B, for another test.